After an acquisition, a farm-equipment marketplace owns one Claude API feature with tests and one without. The troubleshooting bot arrived with a scored test suite from the other company. The listing-description writer has nothing yet. The lead developer wonders whether he needs two different quality standards.

One is enough, because Anthropic's eval health checklist has two jobs. When an eval is being written, every item is a construction requirement: the runner, grader and case set should satisfy it by default, without waiting for someone to flag a gap. When an eval already exists, the same items form a verification pass, run before anything is built on top of it.

He builds the listing writer's eval to the checklist from the start and verifies the inherited suite against it. Both get another run before the first full paid pass and before round 1 of a hillclimb (iterative tuning against the eval).